The function that runs custom tools in a Claude Managed Agents client (beta, C# SDK) needs two writes before reconnect logic is added. It stores each call's ID before starting the tool, and it stores the output before sending the result. Both go to storage that outlives the client. After a reconnect, a stored call isn't run again: the client resends the saved output, or sends an error result saying that the outcome is unknown. The result is a `BetaManagedAgentsUserCustomToolResultEventParams` with `CustomToolUseID` set to the call's ID.